**What can I hook into around tool calls and permissions?**

Terse version: TypeScript Agent SDK, need the event names.

The `HookEvent` type enumerates every available hook event, and six of its values concern tools and permissions:

- `PreToolUse`
- `PostToolUse`
- `PostToolUseFailure`
- `PostToolBatch`
- `PermissionRequest`
- `PermissionDenied`

Four of them relate to tool calls and two to permissions. `PostToolBatch` is the one that people tend to confuse with `PostToolUse`: it fires once after every tool call in a batch has resolved, before the next model request. Each value is a string literal in the `HookEvent` union, so spell and capitalize it exactly as shown.